A deal lawyer is close to accepting a customer's contract terms when he wonders whether they clash with what his company's public privacy page tells users. The dpa-review skill in the privacy-legal plugin (anthropics/claude-for-legal) covers this by having Claude read two sections of `~/.claude/plugins/config/claude-for-legal/privacy-legal/CLAUDE.md`. One is `## DPA playbook`, holding the team's positions on Data Processing Agreements. The other is `## Privacy policy commitments`. The skill's reason for the second is that the DPA can't contradict what the privacy policy promises. After the term-by-term review against the playbook, its workflow includes a privacy policy consistency check, and then it produces a review memo with redlines as a draft for attorney review.